The owner of a landscaping firm says she would switch to a new prompt for her Claude-based quote-request sorter if accuracy rose by 3 points. Her developer then measures the eval's noise floor, the half-width of the paired-difference confidence interval at the current cases and reps, and gets 5 points.

Those numbers do not work together. An eval can detect a useful win only when its noise floor is no larger than the smallest improvement someone would act on, and 5 is larger than 3. Hill-climbing now, with rounds of edits scored against this fixed eval, could use five rounds without showing the gain she cares about.

The `/claude-api hillclimb` workflow raises this before the first round and offers three remedies: run more reps, add more cases, or switch to a finer-grained metric. The noise floor must also not exceed the headroom, which is ceiling minus baseline.